**Glossary: terms for starting an eval hill-climb**

A hill-climb repeatedly edits a Claude-powered app and rescores it on a fixed eval. These terms come up before the first round.

**Ablation.** A rerun of the eval with the tuned mechanism switched off, such as a memory store or a tool. If the score barely drops, the eval is not measuring that mechanism, and tuning it will never register.

**Headline metric.** The eval's main quality score. Raising it is the recommended goal when the eval is new and the score clearly has room to grow.

**Inspectable mechanism.** A property of an eval that lets you see why a variant won, for instance through a tool-call trace or an artifact the variant wrote and later reused. Its opposite is a black-box delta, a score difference that cannot be attributed to a cause and may not generalize.

**Primary target.** The quantity the analyzer, which reads transcripts and proposes changes, is aimed at in every round. The goal chosen for the climb sets it.

**Run-to-run variance.** How far scores move between reps (repeated runs) of an unchanged app. Where the baseline's per-rep scores swing widely, a win looks exactly like noise. Raise the rep count or pick a calmer slice of cases.

**Signal per token.** The criterion for choosing among candidate evals or slices. It favors a mechanism that really drives the score, low variance at small rep counts, and inspectable results.

**Stopping condition.** The rule that ends the loop. It is phrased against the metric the goal selects, which need not be the headline metric.